Suppose a hook blocks a submitted prompt and the block message should not repeat that prompt. In the TypeScript Agent SDK, the hook returns `decision: "block"` at the top level and adds a boolean inside `hookSpecificOutput` that omits the original text from the message. That boolean is `suppressOriginalPrompt`. It is one of three optional fields, next to `additionalContext` and `sessionTitle`, on the output for the `UserPromptSubmit` event.

```typescript
{
  hookEventName: "UserPromptSubmit";
  additionalContext?: string;
  sessionTitle?: string;
  suppressOriginalPrompt?: boolean;
}
```